`manifest_error_code` identifies why a Claude Plugins API plugin marketplace validation could check nothing. Seven values mean the same request should be tried again later:

- `marketplace_host_rate_limited`
- `marketplace_host_server_error`
- `marketplace_host_timeout`
- `marketplace_host_unreachable`
- `marketplace_repo_access_denied`
- `marketplace_validate_deadline_exceeded`
- `marketplace_validate_network_error`

Any other code usually points to something to fix, which `manifest_error` describes. More codes may be added. `marketplace_validate_deadline_exceeded` can recur when plugin sources outside the marketplace are too many or too large. The Plugins API is limited to Claude Enterprise organizations without HIPAA readiness enabled.